`1.1.1.1` on port 443 is one of the outside addresses tested by `wait-for-egress-rule`, the init container that delays a Claude Code self-hosted runner pod on Kubernetes until the egress rule for the self-hosted Agent Proxy (public beta) is in effect. The check passes only when the connection fails:

```bash
if ! connects "${KUBERNETES_SERVICE_HOST:?}" "${KUBERNETES_SERVICE_PORT:?}" &&
  ! connects 1.1.1.1 443 && ! connects 169.254.169.254 80 &&
  connects <proxy-host> 8443
```

If a pod outside the rule can't connect to `1.1.1.1` on port 443, swap in an address that such a pod can connect to on that port.